A Zoom Team Chat app needs one value that gives it an OAuth identity and another that it uses for OAuth token exchange. Zoom Marketplace shows the pair at Team Chat app -> App Credentials. The Zoom plugin's Team Chat environment variable reference, in Anthropic's knowledge-work-plugins repository, assigns the identity to the `.env` key `ZOOM_CLIENT_ID` and the token exchange value to `ZOOM_CLIENT_SECRET`, and it gives "Yes" in the Required column for each.